The person who set up a brewery's distributor-order agent has left, and the replacement is stuck at a password prompt. She wants to prove that her database dump tool can reach the cluster's database before an update, and nothing in the handover notes lists the credential.

She may not need the notes. In a default Kubernetes install of self-hosted Claude Managed Agents, the database password lives in a Kubernetes Secret named `cma-server-db`. With the password from that Secret, she can check that `pg_dump` connects, a check that belongs before the upgrade to release 0.20.0.

The location holds for the default install, so a customized deployment may keep the password elsewhere. While testing, she should also verify that her `pg_dump` has the same major version as the database server (16 or later), or a restore can fail.